Before writing a homemade checker for plugin uploads, a developer at a fitness-club chain asks whether Claude Enterprise already inspects new versions and where the verdict can be read.

It can, through content scanning, an organization setting that is turned on in claude.ai. While it is on, newly stored plugin versions are scanned, though claude.ai exempts some. The Plugins API reports the outcome in `content_scan`, which she reads for a given version with `GET /v1/organizations/plugins/{plugin_id}/versions/{version}` and an Enterprise Admin API key (`read:plugins` is accepted).

Her code must handle `content_scan: null`, which means the version was not scanned, for example because it was stored before scanning was turned on. Scanning is not offered to organizations that use customer-managed encryption keys or zero data retention.